**Don't leave paused batch turns until morning**

A batch on Claude's Message Batches API ends overnight, and the plan is to review the output the next day. That delay carries a risk if any `succeeded` result is really a paused turn, since the resumption token needed to continue it can expire soon after the batch ends. Looking for pauses and resuming them should happen promptly. This caution applies to batch requests that use Resumable Messages.